**Where a user can remove the label block**

Someone working on a computer that has no device-management profile is able to change Claude Desktop's configuration, and that includes deleting the entries that block Microsoft Purview sensitivity labels. An administrator can't count on label blocking to protect files or email on those machines. The removable setting is `sensitivityLabels`, the label list in the local Microsoft 365 connector's `managedMcpServers` entry.